Amara runs machine learning infrastructure for a retailer that reaches Claude through Google Cloud (Anthropic managed). She wants to pull down a file created by the code execution tool and is unsure where her project, her workspace and her Google credentials belong in the request.

For the Download File endpoint on Google Cloud (Anthropic managed), the project and the workspace ID are both part of the URL, and a gcloud access token serves as the bearer token:

```bash
curl https://claude.googleapis.com/v1/projects/$ANTHROPIC_GOOGLE_CLOUD_PROJECT/locations/global/workspaces/$ANTHROPIC_GOOGLE_CLOUD_WORKSPACE_ID/invoke/v1/files/$FILE_ID/content \
    -H 'anthropic-version: 2026-10-21' \
    -H "Authorization: Bearer $(gcloud auth application-default print-access-token)"
```

The host is `claude.googleapis.com`, the location segment is `global`, and the usual path `/v1/files/{file_id}/content` follows `/invoke`. The command `gcloud auth application-default print-access-token` supplies the token. Amara's file is eligible because a tool generated it, which is the condition for any download.